128k output is built into Claude 4+ models. For code written with the Anthropic C# SDK, this removes two things: no `output-128k-*` beta header has to be sent, and the beta namespace (`Anthropic.Models.Beta.Messages`, used by `client.Beta.Messages`) doesn't have to be involved. The ordinary `client.Messages` path with `MaxTokens = 128000`, used with streaming, is sufficient.